**I've never come across Payhawk. Setting the Claude plugin aside, what does the product itself do?**

In its Claude marketplace listing, Payhawk describes itself as an AI-native spend management platform. It says it orchestrates global money across five areas, namely Cards, Expenses, Travel, Accounts Payable and Procurement, "for maximum control, automation and savings." By Payhawk's account, the platform provides a global money account on top of a company's ERP (enterprise resource planning system). That account is combined with agents that enforce rules, policies and budgets on every payment, and Payhawk says this comes with an effortless spending experience for employees.